Gradial, a platform that executes enterprise marketing work with AI agents, reported higher first-pass accuracy on content execution with Claude. According to Anthropic's case study, that accuracy means content passes governance checks faster, which translates to higher throughput and 90%+ faster time-to-live for campaigns. The study also gives a single-customer figure: campaign execution time was 90% faster for one technology customer with Gradial using Claude Opus 4.7.